The dashboard of a pottery-glaze advisor shows one number, the average pause after a reply finishes, and it looks comfortably short. Even so, the app keeps missing its Claude API prompt cache after long recipe explanations.

That metric has two faults. Generation time counts against the cache's TTL (time to live), so a lengthy reply uses up part of the window before the potter has read a word. The gap to record runs from the start of one request to the start of the next.

An average also hides the shape of the data. Many quick follow-ups mixed with a few kiln-length absences can yield a mean that describes neither. Choose the duration from the distribution of start-to-start gaps: the 1-hour duration writes at 2x instead of 1.25x, pays only through misses prevented, and costs more than the default on gaps beyond an hour.